Sending two values under one header name with the `anthropic` Python SDK 1.x is done by joining them with a comma in a single entry:

```python
client.with_options(default_headers={"X-Label": "first,second"})
```

Older code may have got both values out by writing the name twice, for example as `X-Label` and `x-label`. After an upgrade from 0.x, only the later of those two entries survives. The cause is case-insensitive header merging, which treats both spellings as the same header.